Create Service Account Workspace Member is the Claude API endpoint, in the beta organization API, that creates a workspace membership for a service account. It is a POST request to the workspace's `service_accounts` path:

```
POST /v1/organizations/workspaces/{workspace_id}/service_accounts
```

The call requires an OAuth access token with the `org:admin` scope, and Admin API keys are not accepted. List Service Account Workspace Members uses the same path with GET.